A genealogy site plans to turn old family letters into readable narratives and wants a budget before starting. The job should use about 10 million input tokens and 2 million output tokens, and no customer is waiting on it.

The Message Batches API handles such requests asynchronously at half the standard price. Its rates per MTok (million tokens) are $4 input and $20 output for Claude Fable 5.2 and Claude Mythos 5.2. Claude Fable 5.1, Claude Fable 5, Claude Mythos 5.1 and Claude Mythos 5 are billed at $5 input and $25 output.

The letters would cost $40 + $40 = $80 on Claude Fable 5.2, or $50 + $50 = $100 on Claude Fable 5.1. All three Mythos models have limited availability and are open only to organizations verified through Anthropic's verification programs.